The top-level `cache_control` field enables automatic prompt caching for Claude, and it is not supported on Amazon Bedrock's `bedrock-runtime` endpoint. Prompt caching as a feature does work on that endpoint. What changes is how you request it: use explicit cache breakpoints instead of the field at the top level of the request.